Andy Fang of DoorDash listed standardizing skills across a team among the things that were really helpful in the company's AI adoption. His example, given on "Office Hours with Boris Cherny," came from mobile development, where the team put together skills that make it easy to spin up the simulator and test particular workflows. Work that had been manual and annoying for an engineer to instrument became a skill that can be called and run in the background.